**Connecting a localhost port to the mounted proxy socket**

A Docker container that runs Claude Code with `--network none` has no direct route to other hosts; its way out is the Unix socket of a proxy running on the host, mounted with an option such as `-v /var/run/proxy.sock:/var/run/proxy.sock:ro`. When Claude Code is told to send requests to a port on `localhost`, a relay inside the container has to carry traffic from that port to the socket. This step applies whenever the `localhost` port is set through `HTTP_PROXY` or `ANTHROPIC_BASE_URL`.